**Managed settings `enabledPlugins` and `--plugin-dir` in Claude Code**

An `enabledPlugins` entry in managed settings gives a plugin the highest precedence in a Claude Code terminal session's name conflicts, whether its value is `true` or `false`. A `--plugin-dir` copy whose manifest name matches the name part of that id isn't loaded. With the managed entry below, the name part is `hello`, so a `--plugin-dir` plugin named `hello` is ignored:

```json
"enabledPlugins": {"hello@example-marketplace": false}
```

The message has the form `--plugin-dir copy of "<name>" ignored: plugin is locked by managed settings`.